**`trajectory/scores.tsv` and the files behind it**

`trajectory/scores.tsv` is produced by the report builder, full or lite, and never by the eval runner. In the `/claude-api hillclimb` loop for a Claude-powered app, the builder regenerates it from what the runner writes into each round's `vN/` directory:

```
vN/results.jsonl               per-case results
vN/summary.json                aggregate
vN/traces/<id>_rep<k>.json     transcript for case <id>, rep <k>
```

A transcript is saved for every case in the eval.